`tags` is an optional body parameter of Update Workspace in the Claude API (`POST /v1/organizations/workspaces/{workspace_id}`). It holds user-defined tags as a map of string keys to string values, and it also accepts null. One restriction applies to the keys: they may not begin with `anthropic`. This body sends two tags, `env` and `team`:

```json
{
  "tags": {
    "env": "prod",
    "team": "platform"
  }
}
```